`BetaClaudeTagSettingsCreate` is the beta Claude Tag API object that holds the settings in a request that sets a Slack channel up. It distinguishes omitting a setting from sending it as null. A setting left out of the object is not set, and a setting sent as null is cleared. Changes to existing settings use a separate object, `BetaClaudeTagSettingsUpdate`.